Last month Lucia, who runs a catering business, spelled out a report of her sales and costs. Today she wants it again and dreads being walked through the same questions.

She should not be, under the report-pack skill in Anthropic's Small Business plugin. Its first step calls `report-builder`, the skill that builds the report, and `report-builder` checks its saved definitions first. When the pack already has a saved definition, as Lucia's does, it reruns without re-interviewing her.

A brand-new pack is handled differently: `report-builder` builds the spec and gets one confirmation from the owner before running it. The skill calls this the spec confirmation gate. Its reason for skipping the gate on saved packs is that re-asking someone to describe a report they defined last month "is the fastest way to make this command feel broken."